# How to point a Claude Code plugin at custom themes, monitors, evals and types

Suppose a Claude Code plugin keeps its themes, monitors and eval cases outside their default locations. Its manifest, `.claude-plugin/plugin.json`, handles all three through the `experimental` object, a container for `themes`, `monitors` and `evals`. The manifest shape of these keys may still change.

```json
{
  "name": "deploy-tools",
  "types": "./types/mod.d.ts",
  "experimental": {
    "themes": "./appearance/",
    "monitors": "./config/monitors.json",
    "evals": "./tests/evals/"
  }
}
```

1. **Write paths from the plugin root.** A manifest path is a string relative to that root, in the style of `"./custom/commands"`. It isn't relative to the `.claude-plugin/` directory.
2. **Set `experimental.themes`.** Give one path or an array of paths to theme files or directories. Doing so replaces the default `themes/` scan.
3. **Set `experimental.monitors`.** Supply a `.json` file that holds the monitors array, or place the array inline. Without the key, the location is `monitors/monitors.json`. Monitors don't start with the `-p` flag.
4. **Set `experimental.evals`.** Name the directory holding the plugin's eval cases when that isn't the default `evals/`. Running `claude plugin eval --eval-dir` overrides the manifest value.
5. **Add `types` if the plugin has a mod.** This key is top-level and not part of `experimental`. It is a path to a `.d.ts` file declaring the mod's `$.state` values and `$` nouns.
6. **Validate.** Run `claude plugin validate ./my-plugin`. If `themes` or `monitors` sits at the top level of the manifest, the key still loads, but the validator warns about it. Move it under `experimental`.